A site reliability engineer is planning a long agent job that works through a bug backlog. He worries about what happens if the place where the code runs goes away halfway through, and whether it has to stay up while no tool is in use.

Claude Managed Agents keeps the harness, which calls Claude, separate from the sandbox, where the agent's code runs. Anthropic lists three consequences of that separation. An agent doesn't depend on one sandbox surviving its whole run. Sandboxes start only when a tool needs them. Session history lives outside the sandbox as an event log.

For the engineer, the job is not tied to the life of a single sandbox, and the history of the run is kept somewhere else. The design applies to the hosted service, to self-hosted sandboxes, and to full self-hosting.